**Fetching the last week of Claude API spending in Python**

To see what an organization spent on each recent day, pick a window that begins and ends at midnight UTC, format both ends as `%Y-%m-%dT%H:%M:%SZ`, and ask for one-day buckets, at most 31. The Claude Cookbook sends those values as `starting_at`, `ending_at`, `bucket_width` and `limit` in a GET request authenticated with an Admin API key. The endpoint that answers is the Admin API's `cost_report`, which omits Priority Tier costs.

```python
import os
from datetime import datetime, time, timedelta
import requests

days_back = 7
fmt = "%Y-%m-%dT%H:%M:%SZ"
end_time = datetime.combine(datetime.utcnow(), time.min)
response = requests.get(
    "https://api.anthropic.com/v1/organizations/cost_report",
    headers={
        "anthropic-version": "2023-06-01",
        "x-api-key": os.getenv("ANTHROPIC_ADMIN_API_KEY"),
        "Content-Type": "application/json",
    },
    params={
        "starting_at": (end_time - timedelta(days=days_back)).strftime(fmt),
        "ending_at": end_time.strftime(fmt),
        "bucket_width": "1d",
        "limit": min(days_back, 31),
    },
    timeout=30,
)
```